A hotel chain is porting its review-reply generator from C# to Go, and the developer doing the port wants the Claude calls matched line for line. Both versions go through the company's AWS account.

Each SDK has a client for Claude in Amazon Bedrock on the `bedrock-mantle` endpoint. The C# client comes from `Anthropic.Bedrock` and sends requests with `client.Messages.Create(...)`:

```csharp
using Anthropic.Bedrock;
using Anthropic.Models.Messages;

var client = new AnthropicBedrockMantleClient(new() { AwsRegion = "us-east-1" });

var message = await client.Messages.Create(new()
{
    Model = "anthropic.claude-opus-5-5",
    MaxTokens = 1024,
    Messages = [new UserMessageParam { Content = "Hello, Claude" }],
});
```

In Go, the constructor takes a context, returns an error alongside the client, and spells the region field `AWSRegion`:

```go
client, err := bedrock.NewMantleClient(
	context.Background(),
	bedrock.MantleClientConfig{AWSRegion: "us-east-1"},
)
```

Requests then go through `client.Messages.New(...)`. The `bedrock` package is imported from `github.com/anthropics/anthropic-sdk-go/v2/bedrock`.